**Q: Does Juno use different Claude models for different jobs, as I've been told?**

It does. Anthropic's case study on Juno, an AI health assistant for chronic illness, describes a three-way split among Claude model families, without version numbers. Claude Sonnet carries the everyday conversation, meaning the daily check-ins where someone describes how they're feeling. Claude Opus takes the tool calls where accuracy matters most. Underneath each conversation, Claude Haiku reads the transcript, extracts symptoms and patterns, and scores them on a severity scale that Juno developed as its own.